`filename` and `filename*` are the two places a script can get the name of a Claude Enterprise file downloaded through the Compliance API. The `filename` field appears in the chat messages response and in Get file metadata. The `filename*` value is in the download's `Content-Disposition` header and must be decoded. Both are untrusted input. Before using one as an output path, keep only the base name, allow only characters that are safe on your filesystem, and refuse names that begin with `-` or `.`.